An 80% drop in operational costs, with output quality staying high, is one of the headline results in an Anthropic customer case study about a sermon-to-content company. The company's Founder and CEO, Michael Whittle, said the reduction happened overnight, at the point when Claude Sonnet was integrated into the platform. The business reporting this saving is Pulpit AI, which lets pastors upload a sermon and get many pieces of content back.